**Defaults that come with `"multiagent_20261001"`**

`"multiagent_20261001"`, as the `multiagent.type` of a Claude Managed Agents agent (beta), starts with two abilities on and one off. `workflows` (dynamic workflows, which run many agents in the background) and `subagents` (direct delegation to other agents) are enabled, and `advisor` (a model consulted for guidance) is disabled. An agent that should use dynamic workflows alone needs delegation switched off explicitly:

```json
{
  "multiagent": {
    "type": "multiagent_20261001",
    "subagents": { "type": "disabled" }
  }
}
```

Amazon Bedrock accepts only the `coordinator` type in this block.